**Fields of the `Issue` type in the Linear GraphQL API**

`Issue` is the Linear GraphQL API type for an issue, and the linear-api skill's reference in anthropics/claude-tag-plugins annotates several of its fields. `description` is Markdown, whereas `descriptionState` is ProseMirror. `branchName` holds the suggested git branch. `priority` ranges from 0 to 4. `relations` covers blocks, blockedBy, related and duplicate.

```graphql
issue(id: "ENG-123") {
  description
  descriptionState
  branchName
  priority
}
```